**Q: Why won't Claude Code publish an artifact from a file on our network share?**

Claude Code 2.1.284 changed artifact publishing to refuse files on a network share. The release notes name two forms: a `\\host\share` path and a `/net` automount. There is one exception, which is a file on a mapped network drive that was added with `--add-dir`. Both parts of the exception matter: the location has to be a mapped network drive, and that drive has to have been added with `--add-dir`. A file addressed directly through a `\\host\share` path or a `/net` automount is refused.